Henrik's infrastructure repository uses a git clean filter that encrypts certain files before git stores them. He runs an ultrareview of his branch with `/code-review ultra`, and Claude Code answers with a message starting `Not uploading this working tree`.

The refusal is deliberate. When Claude Code uploads a local repository, for a cloud session or for an ultrareview of a branch, it has to know which attribute rules apply to each file. Three git settings decide that: `core.ignoreCase`, `core.attributesFile` and `attr.tree`. If the upload can't follow one of them, it could miss a rule, and a file that git normally transforms before storing, like Henrik's encrypted ones, could reach the cloud as it sits on disk. Claude Code therefore uploads nothing. The message names the setting involved, and its last sentence gives Henrik the fix.